**I'm piloting Chat and Cowork unified with one role, but some roles in the list won't let me clear them. What's going on?**

That's expected on Claude Enterprise. When you turn on the organization setting for the new unified Claude experience, a list of roles opens, and for a pilot you clear every role other than the pilot role that you can. Some can't be cleared: the built-in roles, and roles set to "All capabilities" or "All generally available." Users on those roles get the new experience along with your pilot group unless you move them first, for example to a custom role that has Chat and Cowork unified turned off.